**How the Claude Cookbook RAG guide grades answers end to end**

Retrieval augmented generation (RAG) lets Claude answer questions from a knowledge base. The Claude Cookbook's Retrieval Augmented Generation guide, published July 2, 2024, measures the retrieval pipeline and end-to-end performance independently. The end-to-end evaluation covers 100 questions. For each one, a judge model compares the pipeline's output, called the Generated Answer, with a reference, called the Correct Answer. In the recorded run, Claude 3 Haiku generated the answers and Claude 3.5 Sonnet was the judge.

Each judgment has two parts. The reasoning goes in `<explanation>` tags, and the verdict, `true` or `false`, goes in `<is_correct>` tags:

```
<content>
<explanation>...</explanation>
<is_correct>true</is_correct>
</content>
```

Claude 3.5 Sonnet graded substance in that run, not wording. An answer could use other phrasing, put its points in another order or add detail, and it still passed when two conditions held: nothing in it contradicted the Correct Answer, and no critical information was missing. An answer about using examples in prompts, for instance, elaborated well beyond its reference and received `true`.

Partial credit was not given. An answer that named Canada and Europe in an availability list but left out the United States was marked `false`. So was an answer that correctly placed a tool in the Developer Console but omitted its release date of May 10th, 2024. A contradiction of the reference's core claim also failed, and detailed reasoning did not rescue it.

The full evaluation takes a while to run and may hit rate limits depending on the usage tier, so it can be skipped to conserve tokens. Absolute scores will differ when the evaluation is re-run on current models.